Pages set in multiple columns, or organized into nested sections, call for more than pulling out the text; they need parsing dedicated to the layout itself. That is the position taken in the Claude marketplace listing of a plugin that lets Claude read, search, and extract data from documents. The listing counts these complex page layouts among the cases where its product, LlamaParse, is especially helpful.